Late on a Friday, an operations engineer named Sofia tries to bundle her PDF-handling instructions for Claude. Her terminal prints a list of errors, and no archive appears.

This is the documented behavior of `package_skill.py`, the packaging script in the skill-creator guide from the plugin-dev plugin in `anthropics/claude-plugins-official`. The script validates a skill (a folder containing SKILL.md and optional bundled resources) before zipping it. When validation fails, it reports the errors and exits without creating a package. Validation covers the YAML frontmatter format and required fields, naming conventions and directory structure, description completeness and quality, and file organization and resource references.

The guide's remedy is to fix any validation errors and run the packaging command again:

```bash
scripts/package_skill.py <path/to/skill-folder>
```